A high school chemistry teacher is tired of handouts whose last question is clipped at the bottom of one sheet while the next sheet is half empty.

Anthropic's `k12-lesson-differentiation` skill addresses both problems on its Design pages, the fixed US-Letter artboards of a lesson's Design canvas. Claude is told to plan each page's height before writing it and to budget element heights well, because anything rendered past a page's limits ends up as cut-off content.

Each page is filled before the next starts. A new page begins when the next task or section will not fit, or where `differentiation.json`, the lesson's content file, starts one. When a writing space or grid is last on a page, it runs down to the bottom margin. The extra height goes to the space someone writes in, never to a header.